iCapital said on Anthropic's Claude for Financial Advisors page that it "combines a comprehensive marketplace with the data and infrastructure to manage specialized investments." The company stated that connecting that data through Claude helps turn investment intelligence into actionable insights. It framed the connection around private markets, which it described as becoming a larger part of client portfolios.